**Why save the message count? Can't I just measure the list later?**

*Writing Python against the Claude API. Tracking a `sent` variable for background compaction feels redundant when `len(history)` is always available.*

By the time the summary returns, `len(history)` gives a different number. Background compaction (beta, `compact-2026-09-04`) sends a summary request containing your history as it stands at that moment, then lets the conversation keep adding turns. The summary covers only the messages in that request, so the swap has to leave the newer ones alone, and the saved count marks the boundary.

```python
sent = len(history)  # record this when you send the compaction request
```

Suppose you send 12 messages and 4 more are appended before the response. Measuring late yields 16, and replacing 16 messages would discard four that were never summarized.